Original authorship sent to Anthropic, PBC on purpose, whether to be included in one of the products the company owns or manages or to document one, falls under the contributor terms of the Anthropic SDK for Rust. Changing or adding to an existing work also qualifies. In the project's Individual Contributor License Agreement v2.2, the products are termed the "Work" and the intentionally submitted material is termed a "Contribution."